While setting up a new laptop, Raj typed a model value from memory into his Claude Code settings. At the next launch a line appeared asking whether he meant something else. The warning takes one of these forms:

```text
⚠ Model "<model>" isn't recognized · did you mean "<suggestion>"?
Claude Code doesn't recognize the model "<model>". Did you mean "<suggestion>"?
```

Both mean the same thing: Claude Code doesn't recognize the ID that was set, and the ID nearly spells a model name or alias that it does know.

For Raj it was a typo, so the fix is to replace the value with the suggestion in the place where he set the model, here his settings file. Someone who chose the ID on purpose should leave it unchanged, because the session sends it exactly as written. If Claude Code then assumes the wrong context window for that ID, the window needs correcting.